Looking up FDA warning letters, complete response letters (CRL), Form 483, FDA inspections, import refusals or enforcement reports falls under FDA records and database research in one Claude marketplace plugin. The same category includes openFDA, Drugs@FDA and FDA and drug approvals. The plugin that lists this coverage is Arca Life Sciences, shown in the marketplace as Arca FDA, Trials & PubMed, and it searches only what Arca mirrors.